**Q: A teammate told me Claude Code dumps a wall of minified code and an `ENOENT ... uv_cwd` stack when you launch it from a deleted folder. Is that what I should watch for in my logs?**

Only on older versions. Before v2.1.239, Claude Code started from a deleted working directory crashed, writing minified bundle source and a raw `ENOENT ... uv_cwd` stack to stderr. From v2.1.239 on, it prints a readable message instead, such as `The current directory no longer exists (it was deleted or moved). Start Claude Code from an existing directory.`, and exits with code 1 before the session starts. Your teammate's description matches the earlier behavior, where the underlying problem was the same: the shell was in a directory that had been deleted or moved.